**What do I actually get out of agent versions in Claude Managed Agents? My script makes a new agent each time it runs and seems fine.**

You are giving up three things. In Managed Agents (beta), each update that changes an agent (the persisted config) creates a new immutable version, and sessions (individual runs) pin to a version when they are created. That design lets you:

1. Iterate on the agent, such as tweaking the prompt or adding a tool, without breaking sessions that are already running.
2. Roll back if a change regresses.
3. A/B test versions side by side.

None of this works if `agents.create()` is called fresh on every run. Create the agent once, store its ID, and make later changes as updates to that same agent with `POST /v1/agents/{id}`.